# Choosing certificates for a Claude Enterprise MCP tunnel on Docker Compose

The tunnel stack's proxy needs a server certificate from a certificate authority (CA) that the tunnel trusts. Three options provide it, and you take the first one that fits.

**Your own server certificate** fits when the CA key must stay out of the deployment. No setup component and no renewal job run, which leaves renewal before expiry to you. The CA should serve this tunnel alone. Someone who holds a connect token and can obtain a certificate for your tunnel domain from that CA can impersonate your proxy.

**Your own CA** fits when the deployment can't have a setup token or access to `api.anthropic.com`. You create a tunnel-only CA with `openssl req -x509`, using the EC curve `secp384r1`, `-sha384`, `-days 1825`, `basicConstraints=critical,CA:TRUE,pathlen:0`, and `keyUsage=critical,keyCertSign,cRLSign`. Its lifetime is 5 years, and you replace it more than 90 days ahead of expiry. Never use your company CA here, since anyone able to read `data/` (or the namespace's Secrets on Kubernetes) can read the key.

**A setup token** from an Owner covers the remaining cases and relies on the beta tunnel certificate API. With the token exported as `API_TOKEN`, you run this from the deployment directory:

```bash
docker compose run --rm -T -e API_TOKEN setup </dev/null
```

Setup puts its CA and the proxy's server certificate in `data/`, preserving any CA already there.

If you pick either of the first two options and a setup token already exists for the tunnel, revoke that token and check the tunnel's CAs before you begin.